**Q: Our router picks `output_config.effort` per request based on difficulty. Could that explain the patchy cache hits within a single Claude conversation?**

A: It could. In Claude prompt caching, a new `output_config.effort` value can invalidate cached message blocks, and on some models it invalidates the tools and system caches too. Two cases cause no invalidation. First, setting effort explicitly to the model's default is equivalent to omitting it, so moving between those two forms is harmless. Second, on models that support per-message effort, a change carried in a `role: "system"` message inside `messages` leaves the cached prefix intact. If your model supports per-message effort, have the router send its changes that way.